**Edge Cases, Integration, Quality and Distribution in the plugin-dev checklist**

The pre-release checklist for Claude Code slash commands in the plugin-dev command-development skill (anthropics/claude-plugins-official) ends with four categories. Edge Cases covers missing arguments, invalid arguments, non-existent files, special characters and long inputs. Integration covers working with other commands, with hooks and with MCP (the last two if applicable), and state management. Quality covers acceptable performance, no security issues, helpful error messages, well-formatted output and complete documentation. Distribution covers testing by others, incorporated feedback, an updated README and provided examples.